Picture a Claude API request whose beta advisor tool is defined with `"max_uses": 3`, and whose executor model (the top-level `model`) tries to consult the advisor a fourth time. That attempt goes over the cap, which is counted per request. The outcome shows up in the `advisor_tool_result` block, whose `content` is a union of several shapes. In this case it takes the error shape, with the code `max_uses_exceeded`:

```json
{
  "type": "advisor_tool_result_error",
  "error_code": "max_uses_exceeded"
}
```